Four tools are named on the Claude marketplace page of a property service that covers Spain, Italy, Portugal and France (beta). Two have names that refer to properties, `search_properties` and `property_detail`, and the other two are called `get_howto` and `guide_idealista_assistant`. Together they form the complete tool list shown for idealista, the integration that lets Claude users look for properties to buy or rent.